**Questions and answers about the renewal-tracker skill**

The renewal-tracker skill belongs to the commercial-legal plugin in Anthropic's claude-for-legal GitHub repository. It keeps a register of contract renewals and their cancel-by deadlines.

*Which mode handles which job?*
There are four. Mode 1 takes in a renewal handed off from a contract review. Mode 2 lists upcoming deadlines. Mode 3 scans the CLM (contract lifecycle management system) or e-signature tool to populate the register. Mode 4 reports cancellation windows that were missed.

*Can a deadline appear under two urgency colors?*
No. Mode 2's bands are defined as half-open intervals, so a deadline lives in exactly one of them. The boundary days, 14, 45 and 90, each have a single home rather than two. The skill's reason is that "an off-by-one here puts the most-urgent items into the less-urgent bucket."

*What happens when the report gets long?*
Claude is told to offer a dashboard once more than about 10 renewals fall in the window. The same offer applies any time the user asks for it. The dashboard is shaped for renewals: counts per urgency tier, a timeline of cancel-by dates, and a sortable register showing counterparty, renewal date, annual dollar value and owner.

*Is the Mode 3 scan meant to be the routine way of adding contracts?*
It is described as a one-time bulk load. Once it is done, renewals enter the register at review time.

*Why did the scan flag an agreement?*
Mode 3 flags any agreement whose renewal date can't be determined from metadata. Those contracts need a human to read them.